**Q: What do `internal`, `external` and `none` mean for `safeguards_storage` on a Claude API Workspace?**

`inference_data_privacy.safeguards_storage` in Create Workspace (`POST /v1/organizations/workspaces`, beta organization API) sets where the data that Anthropic's safeguards systems retain for the Workspace goes.

- `external` sends the data, once the attach takes effect, to the External Storage that `external_storage_id` names.
- `internal` means no External Storage. The data goes to Anthropic's storage or, on a cloud provider's platform, to that provider's storage.
- `none` means the organization's zero data retention applies. This type is valid for `safeguards_storage` only.

```json
{
  "name": "Support tools",
  "inference_data_privacy": {
    "safeguards_storage": { "type": "internal" }
  }
}
```

The parameter requires `efs-2026-10-01` in the `anthropic-beta` header, and organizations with zero data retention must use the Console to change to `internal`.